**Getting `AADSTS7000218` when signing in to Claude Desktop on 3P through the broker. Fix?**

That error means **Allow public client flows** is set to No on the Microsoft Entra app registration you sign in against. Open the registration, go to **Authentication**, and set it to **Yes**. You'll find the control on the **Settings** tab under **Web and SPA settings**, or under **Advanced settings** in older versions of the portal. Entra ID needs the setting because token requests made through the OS identity broker, the operating system's built-in Microsoft sign-in component, carry no client secret.